**Use cases for auditing Claude Tag settings**

Auditing Claude Tag settings means using the Claude Tag API to read what applies in Slack channels and where access is attached. It suits three situations:

- Claude's behavior in one channel can't be explained.
- Someone needs to know where access to a sensitive system is attached.
- The organization must report how Claude is configured in every channel.

The API is in beta, and only Claude Enterprise organizations have it.